Where can a developer find sample code for summary indexed documents, the advanced retrieval-augmented generation (RAG) technique that has Claude rank concise document summaries by relevance to a query? And where is a complete implementation of contract summarization with Claude? Both are at https://platform.claude.com/cookbook/capabilities-summarization-guide, which is the summarization recipe in the Claude Cookbook. Look for the summary indexed documents heading there for further details on that technique.